After a music festival wraps up, its organizers no longer want the temporary rule that let Claude check a stage-schedule host from Slack. Their developer has the rule's ID and the ID of the Claude Tag Bundle that holds it.

That rule is a domain entry, which allows or blocks Claude's requests to named hosts. The Claude Tag API (beta, Claude Enterprise organizations only, beta header `experimental-claude-tag-2026-10-21`) deletes it given the entry's `apr_` ID and the Bundle's `capp_` ID. In the Python SDK, with a key holding `write:claude_tag`:

```python
client = anthropic.Anthropic()

deleted = client.beta.organization.claude_tag.bundles.domains.delete(
    "apr_01Tk7mWb4XcQ9dF2yLs8Vn3e",
    bundle_id="capp_011CZkZjLP1cWxj5EtMmdgbq",
)

print(deleted.bundle_domain_id)
```

The entry ID is the first argument, and the Bundle ID goes in `bundle_id`. Deletion can widen Claude's network access, since the environment might allow requests that the entry was stopping, so check what else covers the host first.